**Self-hosted environments for Claude Code**

Self-hosted environments, in public beta as of Anthropic's enterprise guide to securing coding agents (November 23, 2026), are the way to lock where Claude Code cloud sessions can connect. The organization hosts the sessions on infrastructure that it runs, so its own network boundary limits connections. The guide points to this option because Anthropic-hosted environments have no organization-wide network allowlist, meaning no single list of approved destinations that applies across the whole organization.